Answering a business question from warehouse data, profiling a table, checking data freshness, or following a table's lineage upstream or downstream through pipelines can all be requested in plain language, for example "Profile the customers table and check freshness". These warehouse capabilities belong to Data Engineering, a plugin in the Claude plugin marketplace.